**I've got about 30,000 Claude requests, each with a long transcript pasted in. That's far below the request cap, so one batch should be fine, yes?**

Check the bytes too. The Claude Message Batches API limits a single batch to 100,000 requests or 256 MB, so the request count is only half of the picture. Your 30,000 requests clear the first number easily, but long transcripts add up: at roughly 10 KB per request, the total is around 300 MB, which is over the size limit. Measure the payload before you submit it. If it exceeds 256 MB, split the work into several batches, keeping each one within both 100,000 requests and 256 MB.